**Claude Motion is just a front end for an AI video generator, isn't it?**

It isn't. Claude Motion does not call a video generation model. It creates animation by writing code, and that code animates your text, charts, shapes, and images. The result is an animated explainer built as code you can edit, so words, numbers, and timing can still be changed afterward. Anthropic announced Claude Motion on October 8, 2026, as a beta on Team and Enterprise plans, listed under Artifacts in the Claude changelog.